**Q: Where's the on/off switch for the console that comes with self-hosted Claude Managed Agents?**

It is the `console.serve` setting, which decides whether your server serves the console. The default is `true`, so the console is served unless you turn it off. Put the key in the server's YAML settings file, which is `compose.config.yaml` on Docker Compose and the `server.config` value of the server Helm chart on Kubernetes:

```yaml
console:
  serve: false
```

The matching environment variable is `CMA_CONSOLE__SERVE`. On the Compose stack, keep a setting like this one in the file unless a feature's setup instructions call for the variable. After editing the file, restart the servers and check that they started. On Compose, run `docker compose restart cma-server`, then confirm that `docker compose ps cma-server` shows `healthy`.